**Q: Wrapping up a latency project on a Claude API pipeline: five edits and a write-up to hand over. How should I package it all?**

Deliver five diffs, one per change, so that each change's effect on the workload can be told apart from the others. Tag each diff as *measured* (timed and checked on the eval), *proposed*, or *quality not checked* (timed at most).

The write-up opens with today's speed, the results and what was assumed. It ends with three sections in this order:

1. **Where the time goes.**
2. **What was tried**: the options looked at, and what happened with each.
3. **What's left, and the next step.**

Keep that section order; the rest of the report's form is flexible.